The last character of `secret_store.prefix` depends on which secret manager a self-hosted Claude Managed Agents server uses:

- `aws_secrets_manager` or `hashicorp_vault`: `/`
- `gcp_secret_manager`: `-` or `_`
- `azure_key_vault`: `-`

The prefix begins the name of each secret that the server creates. It has no default and is required whenever `secret_store.type` selects a secret manager. The matching environment variable is `CMA_SECRET_STORE__PREFIX`.